**How to Begin Adopting AI in a Legal Team: Guidance from Anthropic's Mark Pike**

Anthropic's December 2025 account of its legal team's use of Claude includes practical guidance for lawyers, drawn from the experience of Mark Pike, Associate General Counsel. Three steps cover the early stages.

**1. List pain points before looking at technology.** Pike advises, "Don't start with 'what can AI do?' Start with 'what do we wish we didn't have to do?'" Useful prompts are what the busiest work is, what drains energy and what feels repetitive. Anthropic's legal team did this on a conference room whiteboard. It named multi-day marketing review turnaround, hours of manual comparison in contract redlining, privacy impact assessment formats rebuilt from scratch, and the triage of physical mail.

**2. Describe the need in natural language.** Pike recalled that the first time he saw Claude Code, "it looked like something from the Matrix," with lines of code scrolling by. He found it intimidating at first glance. He then typed a normal sentence describing what he wanted, and by his account it worked.

**3. Build in human oversight.** The guidance warns that AI can still hallucinate, meaning it can make things up. Citations and outputs should always be verified. AI is suited to the first pass, triage and drafting, and final judgment stays with a person. Pike's own workflows route to lawyers for approval, not around them. As he put it, "We know that AI systems can still hallucinate, and we want to make sure that we're verifying and checking citations to make sure the AI is not making things up."